**Check prompts and tool calls**, on by default in Claude Enterprise Inference hooks, decides whether the AI security server gets prompt frames, and a prompt frame can contain text extracted from an allowed file. Switching it off stops that text from reaching the server. It also ends delivery of members' prompts, tool calls and text that an app puts in a message, so the server checks none of them. Organizations on a HIPAA-ready Enterprise plan, and a few other organization types, can't turn the switch off.